**What's the difference in setup between my own tools and Anthropic's built-in ones like code execution? Swift, Foundation Models framework.**

Anthropic's server tools, which are web search, web fetch and code execution, need only configuration. In Claude for Foundation Models (a beta Swift package targeting the OS 27 betas), you list them per model with `serverTools:`:

```swift
let model = ClaudeLanguageModel(
  name: .sonnet5,
  auth: auth,
  serverTools: [
    .webSearch(maxUses: 5),
    .codeExecution,
  ]
)
```

They run on Anthropic's infrastructure within a single round trip, so the framework has nothing to call on the device. Your own tools work differently: they conform to `Tool`, go in the `tools:` array of `LanguageModelSession`, and are run on the device by the framework.